`AGENTS.md` in the Zoom Plugin (the `partner-built/zoom-plugin` directory of anthropics/knowledge-work-plugins) is a discovery file meant to work across platforms. It describes itself in one line: "Cross-platform discovery file for agent tools that look for `AGENTS.md`." Its contents outline what the plugin provides, its primary entry skills, the shape of the repository and notes on usage.